Every evening Rafael, a regional sales manager, types the day's total into his team's Zoom channel. He would like a program to do it, but the team is used to seeing the number come from him, and he wants it to stay that way.

The Zoom Team Chat API fits this wish. As the Zoom Plugin's API Selection Guide describes it, the API lets an application send messages as an authenticated user, and they appear in Team Chat as if the user had sent them manually. Rafael logs in and gives consent through User OAuth, and the app then uses his access token to post to `https://api.zoom.us/v2/chat/users/me/messages`. His colleagues see something like the guide's reporting example, under his name:

```
User: "Daily sales report: $10,000"
```